No Anthropic SDK is installed in a C# plug-in that labels tracks for a radio station's music library; it posts to the Claude API over plain HTTP. The maintainer traces the plug-in's own work and wants the Claude API's records tied to it.

For raw HTTP or another client, the link is made by trace context injection: copying the context of the active OpenTelemetry span (the trace record currently open) into the outgoing request's headers. `TraceContextPropagator` and `PropagationContext`, both in `OpenTelemetry.Context.Propagation`, do the job.

```csharp
using System.Diagnostics;
using OpenTelemetry;
using OpenTelemetry.Context.Propagation;

new TraceContextPropagator().Inject(
    new PropagationContext(Activity.Current?.Context ?? default, Baggage.Current),
    request,
    (carrier, key, value) => carrier.Headers.Add(key, value));
```

`request` is the plug-in's outgoing request, `Activity.Current` is the active span, and the lambda adds each key and value as a header. Code that uses the Anthropic C# SDK instead calls it from inside its own span.